Halfway through pulling three months of orders for her online sticker shop, Lena's payment service starts refusing further requests. She wants her monthly promotion plan today and doesn't know whether to wait or give up.

The content-strategy skill in Anthropic's Small Business plugin has a set procedure for PayPal. Claude fetches merchant transactions via `list_transactions`. If it hits a rate limit, which is a cap on how many requests are accepted, Claude pauses 30 seconds and retries once. It does not keep retrying beyond that. If PayPal is still blocked, Claude offers Lena a choice: "PayPal is rate-limited. Would you like to switch to QuickBooks or Square instead, or I can continue with historical data I already pulled?" She can then change data source or let the analysis go ahead on what was already fetched.